"Has it been approved or not?" asks a product manager, Dana, after hearing that a proposed change to the Model Context Protocol (MCP) is "going in front of the maintainers." She has to fill in a line for her weekly planning note.

Proposals for major MCP changes are called Specification Enhancement Proposals (SEPs), and each has a status. The one that fits what Dana heard is In-Review, which means the SEP is ready for formal review by the Core Maintainers. It differs from Draft, where a sponsored proposal is undergoing informal review, and from Accepted, the status for a SEP that has been accepted and awaits a reference implementation.

Dana should check the SEP's status. If it reads In-Review, her note can say that the proposal is ready for the Core Maintainers' formal review, and she should not report it as approved.